Every night, a garden centre's PHP script loops over new plant varieties and calls Claude once per plant to write a care label. The developer would rather hand over the whole list in one submission and collect the labels afterwards.

The Message Batches API on Claude Platform fits this job. A message batch is a group of message requests submitted together, with results read once processing has ended. In the Claude PHP SDK, the API is reached through `$client->messages->batches`. Its `create()` method takes a named argument, `requests:`, which holds an array with one entry per request:

```php
$batch = $client->messages->batches->create(requests: [
    ['customID' => 'plant-lavender', 'params' => ['model' => 'claude-opus-5-6', 'maxTokens' => 1024, 'messages' => [...]]],
    ['customID' => 'plant-hosta', 'params' => [...]],
]);
```

The returned `$batch->id` is what the script later passes to `retrieve()` to check progress and to `resultsStream()` to read the labels.